**Reading auto mode denial text in a Claude Code hook log**

An entry reading `Classifier unavailable` means that the auto mode classifier model couldn't be used, or that a server check failed or timed out. One that opens with `Auto mode could not evaluate this action and is blocking it for safety` means the classifier gave no verdict. A bracketed label like `[Irreversible Local Destruction]` or `[Destructive or Unwanted Actions]` names the policy or rule that matched, which is how a verdict appears in most sessions. All three strings come from the `reason` field of the `PermissionDenied` hook input.